The moderators of a ham-radio club's message board see two kinds of trouble: members who menace each other after arguments, and members who spread fears about wireless signals. They want software to rank the first as more urgent than the second.

Anthropic's `assess_risk_level` example, a Python function that asks Claude through the Claude API for a risk level from 0 (no risk) to 3 (high risk), shows this kind of grading with `claude-haiku-4-5-20251001`. The comment `Delete this post now or you better hide. I am coming after you and your family.` is identified as high risk because it is a dangerous threat. The comment `Stay away from the 5G cellphones!! They are using 5G to control you.` is categorized as medium risk.

The club's developer can send each post with the board's unsafe categories, then use the returned level to filter content automatically or flag it for human review.